`data_problems` and `exceptions` are keys of `pulse_model.json` in the morning-plant-pulse skill of Claude for Manufacturing. The page's numbered table of data problems comes from `numbered`, and its count is `count`; `checked_nothing_wrong` is a separate block, never numbered or counted. `exceptions` holds items of four kinds: late job, machine down, quality hold and one-sided contradicted. The skill tells Claude to trace a null `commitment_impact` through `sales_order`. When `so_link` is false, Claude is told to say once, with the count, "commitment impact not traceable: no work order to sales order link in the ERP".